A product manager preparing an internal proposal has read through the code of Anthropic's commerce agents on GitHub and can see what it does. Her reviewers will ask why it is built that way, and she would rather cite the reasoning than guess at it.

The reasoning is published in a blog post titled "The anatomy of effective commerce agents", found at `https://claude.com/blog/the-anatomy-of-effective-commerce-agents`. It explains the design decisions behind the `anthropics/commerce-agents` repository, which holds a shopping agent for customers and a merchant agent for back-office staff. She can read the post alongside the code and link it in her proposal. For customer stories, or to talk to sales, the repository points instead to `claude.com/solutions/commerce`.